**How much of a skill a member downloaded**

A member who downloads a Claude skill may take the entire bundle, a single file or just the instructions. The Claude Compliance API distinguishes these cases with the strings "bundle", "file" and "instructions", and a fourth value, "unspecified", also exists. The value sits in `download_kind`, which every `claude_skill_downloaded` activity from `GET /v1/compliance/activities` carries together with the `skill_id` of the skill concerned.